**Troubleshooting `converse_stream` output for Claude on Amazon Bedrock (Python)**

The `converse_stream` function streams Claude's response as a series of events. In the code below, `client` is the Amazon Bedrock client, `messages` is the list of conversation messages and `model_id` identifies the Claude model.

**Symptom: the console shows whole event structures, not a readable sentence.**

```python
response = client.converse_stream(messages=messages, modelId=model_id)

for event in response["stream"]:
    print(event)
```

Nothing is broken. This basic pattern prints every event on arrival, whatever its type. The stream has several types with different purposes: `messageStart`, `contentBlockStart` (the marker for a new content block), `contentBlockDelta`, `contentBlockStop`, `messageStop` and `metadata`. To show plain generated text to a user, keep the `contentBlockDelta` events alone, since they carry the text chunks.

**Symptom: the first event has no text in it.**

That is expected. A text response always opens with `messageStart`. Multiple `contentBlockDelta` events with the text come next, followed by `contentBlockStop`, then `messageStop`, and `metadata` last. In one sample run, `messageStart` was followed by `contentBlockDelta` events holding fragments such as "The" and "XenonLin".

**Symptom: the text prints as a column of fragments, one per line.**

The cause is the newline that Python's `print` appends to each call. Supplying `end=""` removes it, and the fragments join into running text:

```python
for event in response["stream"]:
    if "contentBlockDelta" in event:
        chunk = event["contentBlockDelta"]["delta"]["text"]
        print(chunk, end="")
```